**An MCP failure status with nothing after it**

When Claude Code reports a connection problem for an MCP (Model Context Protocol) server but adds no explanation, the omission can be deliberate. For one status, the text to print would be exception text, which may contain the server's URL in expanded form, including any secrets inside it. Claude Code never reveals that expanded URL in failure details, so it appends nothing. The status treated this way is `✘ Connection error`.